Seven rounds in, Ingrid wonders whether she should schedule an eighth. She manages a translation agency and has been refining the instructions an agent uses to prepare project briefs. Her reviewer has left blank comments for the last three rounds.

The eval loop for an Agent Skill (propose improvements, apply them, rerun all test cases, grade and aggregate, review with a human) has three stopping points, and any one is enough. She can stop when she is satisfied with the results. She can stop when human feedback is consistently empty, since empty feedback means the output looked fine and the test case passed review. Or she can stop when she is no longer seeing meaningful improvement between iterations. Three rounds of blank comments put Ingrid under the second condition.